Access Transparency, which records when someone at Anthropic views your data, turns on per workspace with Enterprise Frontier Safeguards (EFS) or Enterprise Data Controls (beta on Claude Platform). Your other workspaces get no records unless it's on for your entire organization. If you offer EFS to your customers, different Access Transparency rules apply, but only in the organization that carries your customers' traffic. This is true on Claude Platform, Claude Models on Google Cloud (Anthropic managed) and Claude Platform on AWS.